**2,576 pixels and 4,784 tokens: which limits are these?**

An edge of 2,576 px and a budget of 4,784 visual tokens are the image limits of Claude's high-resolution tier, while the standard tier allows 1,568 px and 1,568 tokens. To resize an image before sending it to the Claude API, first find out which tier your model is on. The matching pair then goes into Anthropic's Python reference helper, `resized_size(width, height, max_edge, max_tokens)`, which returns the size Claude would resize to. Omitting the last two arguments selects the standard-tier values.

```python
STANDARD = {"max_edge": 1568, "max_tokens": 1568}  # the defaults
HIGH_RES = {"max_edge": 2576, "max_tokens": 4784}

resized_size(1075, 1520, **STANDARD)  # (924, 1307)
resized_size(1075, 1520, **HIGH_RES)  # (1075, 1520), unchanged
```